# Worked example: the price of choosing the 1-hour cache late on Claude Sonnet 5.5

A developer runs a long conversation on Claude Sonnet 5.5 through the Claude API Messages API. Prompt caching, which lets a request read a stored prefix cheaply, is set to the 5-minute duration, and the prompt has grown to just over 100,000 tokens. The developer now wants the 1-hour duration.

**Step 1: price the switch.** In Anthropic's tests, the first 1-hour request that adds a turn to a 5-minute conversation reads none of it and writes the full prompt at the 1-hour rate. At $4 USD per million tokens, 100,000 tokens come to $0.40 USD, which matches the measured cost. An ordinary cached turn cost $0.010 USD, so the switch equals about 40 such turns. The charge occurs once, because the next 1-hour request reads everything. A system prompt that had the 1-hour duration from the very first request remained readable.

**Step 2: compare other models.** The same pair of requests measured $2.01 and $0.026 USD on Claude Fable 5.1, $0.80 and $0.020 USD on Claude Opus 5.5, and $0.10 and $0.005 USD on Claude Haiku 5.5 at its long context prices. All used `max_tokens` of 16.

**Step 3: ask whether the longer duration suits the traffic.** Anthropic's 20-issue triage job on Claude Sonnet 5.5 gives reference points. Uninterrupted sessions were 19% cheaper on average at 5 minutes, close to the roughly 20% that write prices predict, and 2-minute gaps left them 21% to 24% cheaper in each run. Pauses of 6 to 32 minutes reversed the result: before 10% of turns, they made the 5-minute setting 54% more expensive. Before 5% of turns, the excess was 5%, inside run-to-run variation.

If about one turn in ten follows a long pause, starting at 1 hour avoids both that excess and the $0.40 USD rewrite.